**Making a pending bucket available in the Claude API**

A bucket that an organization registers with the Claude API as External Storage starts out as `pending_configuration`. To have it verified and made available, send a `POST` to `/v1/organizations/external_storage/{external_storage_id}/activate`. The call cannot serve as a recheck of storage that is past the pending stage: if it is already available, active or draining, the API returns it as it was, without any check. This beta Organization endpoint is named Activate External Storage.